Harvey, a legal AI platform powered by Claude, can be bought through the Claude Marketplace. An organization that already has an Anthropic commitment can apply it to the purchase there. The listing offers a "Request to buy" option and invites organizations to contact the team to find the right path for them.